For looking up a person or a company from a Claude conversation, there are matching pairs of tools: `get_person_info` with `get_person_list_entries`, and `get_company_info` with `get_company_list_entries`. Relationship strength has its own tool, `get_relationship_strengths`, and the current user has `get_current_user`. All six appear in the tool list of the Affinity plugin in the Claude marketplace.